**Q: I work in dark themes all day. Diff review playgrounds are supposed to handle both light and dark, yes?**

Yes. The playground skill's diff review template (playground plugin, anthropics/claude-plugins-official) calls for supporting both modes. Light mode uses body background #f6f8fa with text #1f2328, and file cards in #ffffff with a #d0d7de border. Dark mode uses body background #0d1117 with text #c9d1d9, and file cards in #161b22 with a #30363d border. The template's CSS also sets backgrounds for added and deleted lines in each mode:

```css
/* Light mode */
body { background: #f6f8fa; color: #1f2328; }
.file-card { background: #ffffff; border: 1px solid #d0d7de; }
.diff-line.addition { background: #dafbe1; }
.diff-line.deletion { background: #ffebe9; }

/* Dark mode */
body { background: #0d1117; color: #c9d1d9; }
.file-card { background: #161b22; border: 1px solid #30363d; }
.diff-line.addition { background: rgba(46, 160, 67, 0.15); }
.diff-line.deletion { background: rgba(248, 81, 73, 0.15); }
```